An executive who wants a straight answer to a "what if" question, without needing modeling expertise, is one of the intended users of a supply chain integration for Claude. Others include operational planners, supply chain modelers and analysts, transportation teams, network design teams, and leaders of S&OP/IBP (sales and operations planning or integrated business planning). These groups make up the "Best for" audience in the Claude Marketplace listing for Optilogic.